**Q: Registered my listener on a Zoom Windows Meeting SDK controller. Nothing ever fires. Why?**

The cause that the partner-built Zoom plugin's Windows Meeting SDK guide names for this symptom is a forgotten Windows message loop. The guide, part of Anthropic's knowledge-work-plugins repository, lists the problem as "SetEvent() Does Nothing". `SetEvent()` is the controller method that registers your event listener, for example:

```cpp
audioCtrl->SetEvent(new AudioEventListener());
```

After registration, the SDK calls the listener's methods when events occur; your code does not call them. The guide describes the Windows message loop as required for those callbacks and points to its Windows Message Loop Guide for the fix.